A travel planning assistant built in C# makes its calls through the beta path of the Claude C# SDK. When a traveler switches to a budget mode partway through a chat, the developer wants to add a fresh instruction at that moment. A colleague's example from a non-beta project uses `SystemMessageParam`, and the developer wonders whether that is the type to copy.

The feature is a mid-conversation system message, an instruction placed among the conversation's messages while the top-level `System` parameter is left as it was. Its type name depends on the path. Regular calls use `SystemMessageParam`, and the beta path uses `BetaSystemMessageParam`.

Because the travel assistant is on the beta path, its budget instruction is written as a `BetaSystemMessageParam`. A mid-conversation system message is placed right after a user message, either as the last entry or followed by an assistant turn.